**Who is responsible for isolation in a Claude Code cloud session**

Responsibility depends on where the session runs. In the default case, Anthropic manages the VM, a network proxy applies an allowlist, and another proxy guards the GitHub token. An organization can instead send sessions to infrastructure it has provisioned, and then its own deployment must handle git credentials, control network egress, and isolate the session. Do not assume the default protections carry over to this second arrangement, which Claude Code calls a self-hosted environment.